**Q: I gather I can ask Claude about Adspirer's own pricing and limits through the Adspirer Search Ads plugin, without leaving the chat. True?**

True. The Adspirer Search Ads plugin includes a skill named `adspirer-search-docs` whose purpose is answering questions about Adspirer itself. On the commercial side, it covers pricing, plans, and quota and tool-call limits. It also explains what Adspirer can do, how to connect an ad account, and which platforms and AI clients are supported. Security and troubleshooting questions fall under it too. The plugin's other skills deal with advertising work such as campaigns, competitors and ad copy, while this one has the Adspirer product as its subject.